`context-management-2025-06-27` is the beta identifier that a Claude API request needs in order to use context editing, the feature that clears stale tool results and thinking blocks from an agent's transcript. Since the feature is in beta, SDK calls go through `client.beta.messages.*`. The settings themselves belong in `context_management.edits`, where a strategy type such as `clear_tool_uses_20250919` states what to clear.